Suppose a skill, a subagent definition, a set of hooks, and an MCP server all belong to the same workflow and should be installed together. Claude Code has a package format for this: the components go into a single directory, which Claude Code treats as one installable, loadable unit. That directory of components is called a plugin.